`retry-after` is the response header that Claude Managed Agents (beta) sends when a request exceeds a rate limit. Its value is the number of seconds to wait before trying again. The header arrives with HTTP status `429` and a standard error body whose inner `error.type` is `rate_limit_error`. The Anthropic SDK reads `retry-after` and retries the request automatically.